**Q: PingFederate. SP connection for Claude looks right, wrong email still arrives. Where else?**

Look upstream of the SP (service provider) connection. PingFederate's attribute contract system can pass the email through several layers before Claude receives it: LDAP source → IdP adapter → adapter contract → SP connector → assertion. A mismatch at any one of those layers delivers the wrong value, so inspecting only the SP connection can miss the fault. Trace the email attribute end-to-end, from the LDAP source to the final assertion. For Claude Enterprise plans and Console organizations with SCIM provisioning, the email in that assertion must be an exact string match for the SCIM-provisioned email, or the login won't be matched to a seat.